A `.csv`, a `_sources.csv` and a markdown copy are written on every run of Anthropic's corporate-legal tabular review, regardless of the main format. The main spreadsheet itself is a choice put to the user: an Excel `.xlsx` file or Google Sheets. A work-product header is included with the output. These output rules come from the `tabular-review` skill, invoked as `/corporate-legal:tabular-review` in the `corporate-legal` plugin.